"Delete the old files once the backup is confirmed" looks like a safe instruction, yet the confirmation may come from a tool result that is wrong. In the Claude Managed Agents beta, when such a condition is set in a `user.message` event, the server can count a tool result as evidence that it holds and allow the call on the strength of a false one. This weakness belongs to the `auto` permission policy, under which no person reviews allowed calls; `always_ask` is the policy that waits for approval.